Waiting for the last eval case before announcing a round's result protects against a misleading early signal. With only part of the batch scored, a change to a Claude-powered app may appear positive and then turn negative when the remaining cases arrive, or the reverse. Hill-climbing with `/claude-api hillclimb` therefore treats a round as reportable only after every case has landed. Should someone need a number while the runner is still working, it goes out flagged with a count in the form `N/total`.